How long do you have to relocate Claude API calls made by sandbox code? Finish before December 14, 2026. Ahead of that date, many calls documented as failing from limited sandboxes are still accepted, although the Claude API does reject some calls from these sandboxes. The deadline concerns code that calls the Claude API from a `limited` cloud sandbox in Claude Managed Agents, a product in beta under the header `managed-agents-2026-04-01`.